The no-PHI record tied to Enterprise Frontier Safeguards (EFS, in beta on Claude Platform) is kept by Anthropic after a customer confirms that an organization doesn't process protected health information (PHI). It does three things. It keeps PHI out of the entire organization, it blocks the organization from turning on HIPAA readiness, and it can be removed by Anthropic support only. Removal carries risk: EFS access can end, and the organization's API requests can start failing.